**SSH, private addresses and other HTTPS ports in Claude Tag**

Reaching a server over SSH, calling HTTPS on port 8443, or connecting to a private network address can't be enabled for Claude with a Bundle's domain entries when the environment is hosted by Anthropic. Although `ports` takes numbers from 1 to 65,535, HTTPS access granted this way is confined to 443 there, and non-HTTP protocols are excluded. These restrictions apply to the allow entry, the domain entry with `{"type": "allow"}` as its `action` in the Claude Tag API, a beta for Claude Enterprise organizations.